Odd scraps of braces and quotation marks keep appearing in the chat window of a recipe assistant. Its developer, Kwame, streams responses from the Claude API and pours every incremental update into the same display box.

He needs to tell the two kinds of content block delta apart. A delta is a partial update to one block of a streamed response. The evaluation set of the Claude Cookbook guide "Retrieval augmented generation" (July 2, 2024) describes two types. Text deltas carry text updates in a `text` field. Input JSON deltas carry JSON input updates in a `partial_json` field, which is how `tool_use` blocks are streamed.

Kwame's handler should show the contents of `text` to the cook and collect the contents of `partial_json` in a separate buffer. That buffer is parsed as JSON after the `content_block_stop` event arrives.